Rashid builds scheduling software for a career coaching service. His page has a token and settings ready, and he wants the call to start in a particular box on the page, with his own code told when it begins and ends.

The Zoom Video SDK UI Toolkit, Zoom's ready-made video interface, covers this with three calls, shown in the React example of the Zoom plugin for Claude:

```typescript
uitoolkit.joinSession(containerRef.current, config);

uitoolkit.onSessionJoined(() => console.log('Joined'));
uitoolkit.onSessionClosed(() => console.log('Closed'));
```

`joinSession` takes the container element and the session config, which holds the JWT, session name, user name and feature options. It joins the session and renders the interface in that element. `onSessionJoined` registers a callback for joining, and `onSessionClosed` registers one for closing. The example only logs a word in each, and Rashid replaces those lines with his own handling.